Last week the mail administrator at a concert-venue operator switched off several login methods during a cleanup. Since then, the developer running the company's self-hosted Claude Managed Agents server has seen this in the server log:

```
the server offers no sign-in form this sender can use
```

Retyping the password did not help, because the message is about the method of signing in. The fix belongs on the mail server: turn on `PLAIN` or `LOGIN` sign-in there, and either one is enough. The developer passes that request to the mail administrator and restarts the Managed Agents server once the change is made. A wrong username or password produces a different message, `the server answered 535`. The `check-mail` command shows both.